Dynamic headers are a Claude Code feature for enterprise environments that require dynamic authentication when exporting OpenTelemetry data: a script, configured with the `otelHeadersHelper` setting, generates the headers. They apply only to the `http/protobuf` and `http/json` protocols. Under the `grpc` protocol, Claude Code uses only the static headers variables, meaning `OTEL_EXPORTER_OTLP_HEADERS` and its per-signal variants.

```bash
export OTEL_EXPORTER_OTLP_PROTOCOL=grpc
export OTEL_EXPORTER_OTLP_HEADERS="Authorization=Bearer your-token"
```